Raw files within reach and libraries to process them are what Claude Fable 5.1 needs for its strongest results on dense charts and similarly complex visuals. Put the original images or videos into a container, add basic image-processing libraries (PIL and OpenCV are two examples), and run the model as an agent that can access it. This container-backed agent setup yields the full benefit. A cropping tool by itself helps too when a container costs too much overhead.